**Keeping a loaded log current**

During night shifts, operations engineer Sam keeps an application log loaded in a Claude conversation. New lines arrive constantly, and the copy that was loaded earlier goes stale. Sam wants the host to learn when the file has changed.

Model Context Protocol (MCP) resources, which are data identified by a URI and read by the host, can notify the client when they change. This is called a subscription, and the server's part has two steps. First, it declares `subscribe: true` in its capabilities. Then, when the content changes, it emits `notifications/resources/updated`. The host responds by re-reading the resource.

The `resources-and-prompts.md` reference in Anthropic's `build-mcp-server` skill calls subscriptions useful for log tails, live dashboards and watched files. Sam's log is a log tail, so he exposes it as a resource and adds both steps.